After editing the settings at the top of his Claude Code slash command, a freelance mobile developer named Kwame suspects he deleted the line that closes them off. He also isn't sure he saved the file in the right folder.

Those settings are YAML frontmatter, opened and closed by `---` lines. The testing guide in plugin-dev's command-development skill (`testing-strategies.md`, in Anthropic's claude-plugins-official repository) offers quick shell checks:

```bash
head -n 20 .claude/commands/my-command.md | grep -c "^---" # Should be 2
ls .claude/commands/*.md
test -f .claude/commands/my-command.md && echo "Found" || echo "Missing"
```

The first line counts lines beginning with `---` among the first 20. It should return 2, one opening marker and one closing marker, so a count of 1 would confirm Kwame's suspicion. The `ls` line verifies the `.md` extension, and the `test -f` line prints "Found" or "Missing" for the expected location.